`EnterWorktree` is a built-in Claude Code tool with two forms. Called without a `path`, it creates an isolated git worktree and switches the session into it. Called with a `path`, it skips creation and switches into a worktree that already exists. Location matters for the second form: when the target lies outside `.claude/worktrees/`, Claude Code asks for your approval before Claude enters it. The reason for the prompt is that the session's working directory and its write access both move to the new location.